Structured outputs, then in beta, became usable from Anthropic's TypeScript Bedrock SDK on 2025-11-14. A project calling Claude on Amazon Bedrock that is pinned to 0.25.0 or older predates this support, which entered the `@anthropic-ai/bedrock-sdk` package as an API feature in version 0.26.0.